# Which copyright route to use with Anthropic

Anthropic has separate routes for copyright matters involving Claude. The right one depends on who you are and how far the matter has gone.

**You believe a Claude user is infringing your copyright, and you have not reported it yet.** Send Anthropic a notice of the alleged infringement. Anthropic takes appropriate action on such notices under the DMCA (the U.S. Digital Millennium Copyright Act) or applicable local copyright laws, and also the EU Digital Services Act. You can file with the form linked in the Anthropic Privacy Center article on reporting copyright infringement, or you can mail the notice.

**You already filed a report and think the decision is wrong.** Reread the decision notice that Anthropic sent you. It explains which review options are open to you.

**You use Claude, and Anthropic acted on your content or account because of someone's copyright report.** You can submit an appeal. A counter-notification is the alternative, but only where it is available. The instructions are in the communications you received about the action. If you cannot tell which of the two suits your case, you may want to consult a lawyer.

**You are a rightsholder with a concern under the EU AI Act Code of Practice.** Anthropic has a Code of Practice complaints form for this, located on its EU point of contact page.

The appeal and the counter-notification belong to the user who was reported, while the review options in the decision notice belong to the person who made the report.